**Q: I've been answering support tickets for years, and I'm curious: when the Gleap plugin for Claude writes a customer reply, it draws on our help center and what that customer has been through before, doesn't it?**

It does. Reply writing in the Gleap plugin belongs to a skill called `draft-support-reply`, and the plugin's Claude marketplace listing says the skill drafts a reply to a Gleap support ticket "grounded in the help center and the customer's history." The skill is meant for requests to answer, reply to or respond to a ticket, or to write a customer response. What it produces is a draft; the listing states that replies are sent only after you approve them.